**Briefing: the Rocket Lawyer plugin in the Claude marketplace**

Rocket Lawyer is a plugin listed in the Claude marketplace at claude.com/marketplace/plugins/rocketlawyer. Its one-line description reads "Attorney access for contract reviews & legal protection". The plugin's purpose, as the listing presents it, is to connect a person working in Claude with Rocket Lawyer's network of attorneys so they can talk a legal matter through. The listing names three kinds of matter: a quick question, a complex situation, and a document that needs a closer look. It adds that users do not need to switch between software or start over somewhere else.

*Account requirement.* A Rocket Lawyer account is required, and it is free to start. People who already hold a Rocket Lawyer membership link it. People who do not can create one from within Claude.

*Tools.* The plugin provides ten tools, which are named operations it makes available inside Claude:

- `ask_an_attorney`
- `check_entitlement`
- `create_consult`
- `get_all_questions`
- `get_attorney_availability`
- `get_practice_areas`
- `get_question_status`
- `get_rocketlawyer_legal_options`
- `prepare_document_upload`
- `submit_consult`

The listing gives these tools by name only. Five of the ten names begin with `get_`, and each of the other five opens with a different verb: ask, check, create, prepare and submit.

*How Rocket Lawyer frames the offer.* The listing describes the service as legal protection "in one membership, with legal AI and qualified attorneys at the ready".